**Validator question: can start and end be equal?**

*Writing checks for `search_result_location` citations from the Claude API. I assumed `start_block_index == end_block_index` means that one block was cited.*

They are never equal. The range over a search result's `content` array is half-open: `start_block_index` is the 0-based position of the first cited text block, and `end_block_index` is exclusive, meaning it sits one past the last cited block. The end is always greater than the start, so your check should be a strict inequality.

One cited block shows up as a difference of 1. A search result containing only one text block is cited like this:

```json
{ "start_block_index": 0, "end_block_index": 1 }
```

A citation that covers the third and fourth blocks of a longer result has a start of 2 and an end of 4.